The backup-monitoring agent at a hosting company replies "ok" every time a pause ends, whether a snapshot finished, time ran out, or nothing was in progress. That reply gives `claude-opus-5-6` no information about what happened.

The pauses are calls to the wait tool (`wait_20261101`), part of async tools on the Claude Messages API. Anthropic recommends wording for the answer's `content` that says how the wait ended. It depends on whether the same message has a late result, meaning a later `tool_result` for a call first answered with `status: "running"`:

- It has one, running or final: `A result arrived.`
- It has none and leaves a call running: `No news. The wait ended after {seconds} seconds.`
- It has none and leaves no call running: `No call is running.`

`{seconds}` is the number of whole seconds that the application held the call unanswered, or `0` if it didn't hold it. The API doesn't check this wording.